"Make it look good" is, in the words of Claude Academy's "AI Fluency for Builders" course, "a wish, not a spec." Given to AI as an instruction, the phrase produces nothing useful. The course's alternative is to describe the intended experience with the same precision a builder would use to describe a function. This guidance is one of the key takeaways of Lesson 7, "Discernment for user experience".